`group` and `cost` are the two objects inside each row of a Usage and Cost Analytics API cost report grouped by claude.ai project and project tag (beta, Claude Enterprise). Rows sit in the response's `data` list and also carry `starting_at` and `ending_at`. `group` holds `claude_project_id` and the tag value at `tags.claude_project.<tag key>`. `cost` holds `currency`, `amount`, `list_amount`, and `requests`. For a `row` returned by the Python SDK's `client.beta.organization.analytics.cost.list`, this line reads the `cost_code` value without failing when there is none:

```python
cost_code = (row.group.tags or {}).get("claude_project", {}).get("cost_code")
```